One subscription covered both the Claude app and Claude Code at the time of the Claude 4 Invite Contest, a referral sweepstakes for existing Claude users. The same subscription gave an individual the highest usage limits Anthropic offered to individuals, plus priority access to the most advanced features. The paid plan with these three benefits was the Max plan, and contest winners received four months of it.